No active Tunnels API key and no custom connector aimed at the tunnel domain should remain by the time an Owner shuts down a leaked research preview MCP tunnel marked "This is a beta tunnel" in claude.ai. The keys go first, through **Manage keys** under **Tunnels API** on the **Tunnels** page. Connectors are removed next at claude.ai/admin-settings/connectors, which is **Organization settings > Connectors**. This applies to any leak, and the Owner's third action can't be undone: archiving the tunnel.